`accumulate()` precedes `.await?` in the Claude API Rust SDK. The chain for an accumulating stream, one that builds the final message while it yields events, has a fixed order: `client.messages().create_stream(params)` first, `accumulate()` chained onto it second, and `.await?` last.

```rust
let mut stream = client.messages().create_stream(params).accumulate().await?;
```

Written in this order, the stream can later return the complete message through `final_message()`.